Every time Tomasz wants help with a design task, he copies material out of his team's tools and pastes it into the chat by hand. As the team's design operations lead, he would prefer that Claude Cowork reach those tools itself, but he wants to decide what it can touch.

Connectors are the feature he needs. A connector lets Claude Cowork work directly with one of his systems, and Cowork is more powerful when it can do so. He stays in charge, because the user controls permissions and access. To set one up, he navigates to Customize → Connectors in Cowork and connects the tool. For a clickable prototype, the relevant connectors are Figma, GitHub and, optionally, Google Drive.